The social-content-engine skill's worked example, in Anthropic's small-business plugin, shows a follow-up run using results to shape its next offer. Three weeks into a calendar for Okonkwo Mechanical, a fictional HVAC company, the owner hears that the Kirby Street before-and-after "got the most comments by a distance." That post was on the calendar's Proof theme and showed a completed install. The skill then asks whether to extend the calendar from Jul 30, the date the content gap starts, with more proof posts at the same two a week.